`disableAutoUpdates`, set to `true` in a macOS or Windows configuration profile, governs only some starts of Claude Desktop on a Claude for Government device. When the app starts with a user signed in and can reach Claude for Government, it follows the **Block automatic updates** setting on the Config page. At other starts, such as after a user signs out, it follows the key. Versions earlier than 1.25927.0 differ: the Config page setting alone does not reliably stop updates there, and the app obeys the key at every start, so updates stay off for signed-in users too until the key is removed.